`claude-gateway-bedrock-user` is the example IAM role that Claude apps gateway (Claude Code v2.1.281 or later) assumes for per-developer Amazon Bedrock attribution with `assume_role`. The example AWS deployment's Terraform defines it in three resources: the role, trusting the gateway's task role; a copy of the task role's Bedrock invoke policy; and a task-role policy permitting the assumption.

```hcl
resource "aws_iam_role" "bedrock_user" {
  name = "claude-gateway-bedrock-user"
  assume_role_policy = jsonencode({
    Version = "2012-10-17"
    Statement = [{ Effect = "Allow", Action = "sts:AssumeRole", Principal = { AWS = aws_iam_role.task.arn } }]
  })
}
resource "aws_iam_role_policy" "bedrock_user_invoke" {   # same Bedrock policy as the task role's
  role   = aws_iam_role.bedrock_user.id
  policy = aws_iam_role_policy.bedrock_invoke.policy
}
resource "aws_iam_role_policy" "task_assume_bedrock_user" {
  role   = aws_iam_role.task.id
  policy = jsonencode({
    Version = "2012-10-17"
    Statement = [{ Effect = "Allow", Action = "sts:AssumeRole", Resource = aws_iam_role.bedrock_user.arn }]
  })
}
```